Electric Blue and Neon Cyan are two of the four colors in the Tech Innovation theme, part of the theme-factory skill in Anthropic's anthropics/skills repository. Electric Blue has the hex code `#0066ff` and is labeled "Vibrant primary accent." Neon Cyan has the hex code `#00ffff` and is labeled "Bright highlight color." The theme assigns each a distinct role: the blue is the main accent, and the cyan is for highlights.